**We're designing a multi-step pipeline on the Claude API. Would a second prompt that takes the first output as input help with accuracy, or is it wasted effort?**

That design has a name, iterative refinement, and it's an advanced way to reduce hallucinations (wrong or context-inconsistent text). You pass Claude's output into a follow-up prompt and ask it to verify or expand on its previous statements. Doing so can catch inconsistencies and correct them.

A follow-up prompt might look like this, with `{{PREVIOUS_OUTPUT}}` replaced by the earlier response:

```text
<draft>
{{PREVIOUS_OUTPUT}}
</draft>

Verify the statements in this draft and correct any inconsistencies.
```

Refinement passes don't eliminate hallucinations entirely. Information that is critical, or that feeds a high-stakes decision, still has to be validated.